While reading traffic logs, a developer at a ticketing startup sees her Model Context Protocol (MCP) client's first HTTP request to a partner's server come back as a `4xx`, followed by a working connection. She suspects a bug.

The sequence is the expected one for a dual-era client meeting a legacy server. Dual-era means that the client supports both modern versions (revision `2026-07-28` and later, with per-request `_meta`) and legacy versions (`2025-11-25` and earlier, which open a session with `initialize`). Over HTTP the client attempts a modern request first. The legacy server returns a `4xx` without a recognized modern error body, so the client falls back to `initialize`, and possibly further to the deprecated HTTP+SSE transport. The body decides the matter: a recognized modern error such as `UnsupportedProtocolVersionError` would identify a modern server, and the client would retry with a supported version instead of falling back.